Which Anthropic API should an administrator turn to for audit data instead of session counts or adoption figures? Productivity and engagement metrics belong to the Claude Code Analytics API and the Claude Enterprise Analytics API, while audit and compliance data is provided by the Compliance API. Key provisioning is a distinct step here, because audit and compliance data uses its own key types. An administrator who wants that data follows the Compliance API setup guide, found at https://platform.claude.com/docs/en/manage-claude/compliance-api-access.